**LocalDNS configuration file with `mode` set to `Disabled`**

`localdns.json` turns off LocalDNS, the DNS proxy on each AKS node, for self-hosted Claude Managed Agents pools in `closed` or `gateway` egress mode. Create it by saving Microsoft's LocalDNS configuration template and changing the top-level `mode` to `Disabled`. A new pool receives it through `--localdns-config ./localdns.json` on `az aks nodepool add`. For an existing pool where the release archive's test shows LocalDNS on, run:

```bash
az aks nodepool update --resource-group my-group --cluster-name my-cluster --name mypool \
  --localdns-config ./localdns.json
```

The update reimages the nodes, so running commands stop, while `/workspace` files are kept.